Building budgets, reviewing transcripts, and drafting policy or onboarding communications are the administrative tasks Anthropic names when it addresses university administrators. The company also addresses use beyond a single office, stating that deployment across departments is possible with the security and compliance controls an institution needs. These are Anthropic's claims about how Claude serves administrative teams in higher education.